**Stops that a Claude turn can recover from**

Hitting `max_tokens` doesn't have to be the end of a Claude API turn. The same goes for reaching the server timeout or stopping with `pause_turn`. For any of these three stops, the API is able to pause the turn and issue a resumption token, which a later request uses to carry on from that point. Getting this behavior requires enabling the beta feature named Resumable Messages.